**Q: Where do platform links go in an /alts-brief brief? A references list at the end?**

They go in the Sources line, and there is no references list. The /alts-brief skill in Anthropic's Claude for Financial Advisors plugin places a Sources line above the position table, with an entry for each platform and its read status. Every link that a platform read returned under `sources:` goes whole into that platform's entry, after the status, whatever the status was.

That entry is the brief's one place for the link. The skill rules out a separate list of links under the table or anywhere else. A platform's disclaimer follows the same path: it appears only as a link in that platform's entry, never as text.